**Q: There's a banner in our admin portal starting "Anthropic has provided default seat tiers." Is this something locked that I can ignore, or do I have to act?**

It isn't locked. In Claude for government, that banner in the organization admin portal means Anthropic has set up a self-managed seat tier for your organization to review. A seat tier sets which Claude models users may access and how much they may spend, and a self-managed one has an **Edit** form for changing its values.

Click **Review seat tiers**, then take one of two paths. To change something, adjust the tier in the **Edit** form and click **Save**. To accept the tier as Anthropic set it up, click **Keep these values**.